**Q: I've been testing my Claude Code skill in the same conversation where I wrote it, and the results look great. A teammate says that test is worthless. Why, and what should I do?**

Your teammate has a point. The conversation still holds all the context from authoring the skill, and that leftover context hides gaps in the written instructions: Claude can draw on what you discussed, not only on what the skill says. Use a baseline comparison:

1. Gather a few realistic prompts.
2. Run each prompt in a fresh session with the skill available.
3. Run each again in a fresh session with the skill turned off.
4. Compare the two sets of results.